A developer at a software vendor is building an internal search index over what teams write in claude.ai: drafts Claude revises during chats, and reference documents kept in projects. He needs text for indexing and, in a separate inventory job, only descriptive details.

The Compliance API for Claude Enterprise has a content endpoint and a metadata endpoint for each kind. The drafts are artifacts, versioned documents listed in a message's `artifacts` array. He takes an entry's `version_id` and passes it to Download artifact content for that version's text, or to Get artifact metadata for metadata only.

Project documents appear as `project_doc` attachments from the project attachments endpoint. That attachment's ID goes to Get project document content, which returns the plain-text content, or to Get project document metadata. The indexer uses the two content endpoints, and the inventory job uses the two metadata endpoints.